**Clamp before or after scaling Claude's coordinates?**

Clamp first, against the dimensions of the resized image that Claude processed, then rescale. Clamping means limiting each value to the valid range, and doing it at this stage ensures that a point slightly outside the image can't map outside your original.

Take a 1075x1520 page, which a standard-resolution-tier Claude model resizes to 924x1307. If a returned box edge has x = 930, rescaling it directly gives about 1082, beyond the original's 1075-pixel width. Clamped to 924, it maps to exactly 1075. In Python:

```python
resized_w, resized_h = 924, 1307
x, y = 930, 700  # point returned by Claude
x = min(max(x, 0), resized_w)
y = min(max(y, 0), resized_h)
print((x / resized_w * 1075, y / resized_h * 1520))
```